`aws_region` and `aws_account_id` are required next to `platform = "bedrock"` in an Anthropic Terraform provider block for Claude Managed Agents on Amazon Bedrock. The region has to be one of the AWS regions where Claude Managed Agents is available. A fourth argument, `workspace_id`, names the Amazon Bedrock project and is optional on this platform. The block below includes it.

```hcl
provider "anthropic" {
  platform       = "bedrock"
  aws_region     = "us-east-1"
  aws_account_id = "123456789012"
  workspace_id   = "proj_01AbCdEf23GhIj"
}
```